**Q: Our Zoom App can open in a few different places in the client. How does it find out which one it's in, and where do I read the meeting ID?**

The response from the Zoom Apps SDK's `config()` call has a `runningContext` field that tells the app where it is running. Its values include `'inMeeting'`, `'inMainClient'`, `'inWebinar'` and `'inImmersive'`, among others. For the meeting ID, call `zoomSdk.getMeetingContext()` after `config()` and read the `meetingID` field. The quick start in the Zoom plugin's zoom-apps-sdk skill requests `'getMeetingContext'` as a capability, stores the `config()` result as `configResponse`, and then does this:

```javascript
console.log('Running context:', configResponse.runningContext);

const context = await zoomSdk.getMeetingContext();
console.log('Meeting ID:', context.meetingID);
```